If a rate limit or server error from the Claude API reaches application code that uses an Anthropic SDK with default settings, the SDK has already had its turn. These client libraries resend 429 and 5xx responses on their own, with exponentially increasing waits, up to two retries. A 429 caused by the monthly spend cap is the exception where resending achieves nothing, because it fails until access resumes. The retry count comes from the setting `max_retries`, which is 2 by default.